A recruiting-software developer, Sofia, has an agent that fills in job-board forms but cannot attach the role description as a file. In the Anthropic Python SDK's browser toolset (`browser_toolset_20260801`), the `file_upload` member is off by default, and uploads are refused when no file policy is set. Enabling it takes three options on her driver, `MyBrowser`, a subclass of `BetaAbstractBrowserToolset20260801`:

```py
from anthropic.tools.browser import BetaLocalFilePolicy

browser = MyBrowser(
    backend,
    configs={"file_upload": {"enabled": True}},
    confirm=confirm,
    file_policy=BetaLocalFilePolicy(
        upload_roots=["/task/uploads"],
        download_dir="/task/downloads",
    ),
)
```

Here `backend` is whatever reaches her browser, and `confirm` is her `(context) -> bool` approval function, without which `file_upload` cannot be enabled. `MyBrowser` must also implement `file_upload` itself. Because the member lets the page being browsed read files from the browser host, Sofia has `confirm` ask a person before every upload.